**Code review: a Bash release script for a Claude Enterprise Plugin**

The script under review publishes a version through the Plugins API, which only Claude Enterprise organizations without HIPAA readiness enabled can use (Claude Console organizations cannot).

```bash
status=$(curl -s -o out.json -w '%{http_code}' \
    https://api.anthropic.com/v1/organizations/plugins/$PLUGIN_ID/versions \
    -H 'Content-Type: multipart/form-data' \
    -H 'anthropic-version: 2026-10-21' \
    -H "Authorization: Bearer $ANTHROPIC_API_KEY" \
    -F 'files[]=@/path/to/file')
[ "$status" = 200 ] || echo "upload failed, nothing stored"
```

**The request is right.** The URL, the multipart content type, the `anthropic-version` header and the `files[]` part name all match what the endpoint expects. Please add a comment saying that `ANTHROPIC_API_KEY` must hold an Admin API key with the `write:plugins` scope.

**The failure message can be false.** A 503 with `registration_pending` means the version was stored and simply isn't usable yet. A subsequent version create on that Plugin finishes the job, and the operator should be told so.

**The body is ignored.** Endpoint-specific codes live at `error.details.error_code`. Branch on that value, and keep a default branch, because the general HTTP errors can occur on any method.

**Name clashes need the name.** For a Plugin in the organization's library marketplace, adding a skill named like an organization skill that this API does not list is refused with 409 `skill_name_taken`. The name is in `details.skill_name`, so print the details.

Suggested replacement for the last line:

```bash
if [ "$status" != 200 ]; then
  code=$(jq -r '.error.details.error_code // empty' out.json)
  case "$code" in
    registration_pending) echo "stored, not yet usable; a later version create completes it" ;;
    skill_name_taken)     jq '.error.details' out.json ;;
    *)                    echo "HTTP $status $code" ;;
  esac
fi
```